Hoping for the smallest possible starting context, a brewery's production software developer loops over every entry in the tool list and flags each one to load later, including the entry that does the looking up.

That loop goes one entry too far for Claude Platform's tool search tool, which is available on Claude 4.5 and later models. At least one tool has to stay non-deferred, and normally that is the search tool itself, which should never carry `defer_loading: true`. Every definition, deferred or not, still travels in the request's `tools` array. The flag only marks the tools that shouldn't enter Claude's context up front.

```json
[
  {"type": "tool_search_tool_bm25_20251119", "name": "tool_search_tool_bm25"},
  {
    "name": "get_tank_temperature",
    "description": "Read the temperature of a fermentation tank",
    "input_schema": {
      "type": "object",
      "properties": {"tank_id": {"type": "string"}},
      "required": ["tank_id"]
    },
    "defer_loading": true
  }
]
```

The fix is to skip the search entry in the loop and send the whole array on every request.